# Questions and answers about `delivery` in remote session messages

**What is `delivery`?**
It is a field on each message that the Compliance API returns for a remote session. It is set when the session received the message outside its own turns, with exceptions for unreadable content, and is null on every other entry. Its forms are PollEvent, SessionNotice, QueuedNotification and Unknown. More types may be added, and a `type` that a client does not recognize should be treated as `unknown`.

**Why prefer it to the message's opening line?**
That line is meant for human readers. The server recorded every `delivery` value when it delivered the message, and took none of them from the text.

**Which event does it describe when an entry holds several?**
Each event gets its own text block, and `delivery` describes the first event that names a sender.

**What is a `poll_event`?**
It is an event delivered to the session, with or without a Poll tool call: another person's Slack message, another bot's post, a wake-up, or an event from a source the session subscribed to.

**Does `authority` on a `poll_event` identify the sender?**
No. It gives the server's class for how the session treats the event, so a Claude session's Slack post is `world_event`. `human_principal` is a person trusted to direct the session on its user's behalf, `human_other` is a person not treated as directing it for this event, `peer_agent` is treated as another agent, and `world_event` is treated as observed rather than sent. Null means no class was recorded, or one this API version does not list.

**Does `delivery` survive missing content?**
It does when the content is withheld for size. If the content could not be read, a `poll_event` has `delivery` null. Other types keep only `type`, with all other fields null, and those stored before 2026-08-17 UTC may have `delivery` null.